A DevOps engineer at a media-monitoring firm has blocked out an afternoon to generate fresh credentials and redeploy six services. His Admin just enabled 30-day retention on their Workspace in the Claude Console, and he assumes the old keys are still tied to the organization's zero data retention.

He can cancel the work. Once data retention is on for a Workspace, Claude API requests to Covered Models, such as Claude Fable 5.1, succeed with that Workspace's existing API keys, and new keys aren't needed. One condition applies: the organization must already have access to the model. If requests keep failing, he should confirm that access, check that the key belongs to the Workspace where retention was enabled, and allow for the rare case in which the change takes up to an hour to apply.